**Why unpushed commits are missing from a new Claude Code worktree**

Out of the box, a git worktree created by Claude Code starts from `origin/<default-branch>`, which produces a clean tree matching the remote. To carry your unpushed commits and feature-branch state into the worktree, have it branch from the current local `HEAD`. The choice between these starting points is made by `worktree.baseRef` in settings.json: the remote-based behavior is the default value `"fresh"`, and the local one is `"head"`.

```json
{
  "worktree": {
    "baseRef": "head"
  }
}
```